A sales development rep keeps deleting the first line of her outreach message because it sounds generic. She wants a test for a good opener. The Common Room plugin's Contact Signals Interpretation Guide says that a strong conversation starter references something specific, shows homework, opens a door without forcing one, and connects to value. It gives two templates, with brackets to fill in:

- "I saw your question in the community about [topic] — we just released a feature that addresses exactly that. Would it be useful to walk through it?"
- "Your team's usage of [feature] jumped last month — curious if you're running into [common blocker] at that stage."

The first builds on the contact's community question and the second on a jump in the team's feature usage. She picks the one that matches a signal she has and checks her draft against the four qualities.